Token counting gives exact counts of tokens, the smallest units of a language model, for text sent to Claude. Run it with the specific model you intend to use. The model matters because the characters covered by one token vary by model and by language. For instance, Claude 4.7 and later models and Claude Mythos Preview produce approximately 30 percent more tokens than earlier models for the same text.